**How to import your Skilljar history into Claude Academy**

Anthropic's old course site, anthropic.skilljar.com, closes in early December. Once it has closed, you won't be able to sign in there, view your history, or download certificates. Complete the steps below before then to keep your record in Claude Academy, Anthropic's home for courses and tutorials on AI and Claude.

1. **Save your certificate PDFs.** Download any that you want to keep from anthropic.skilljar.com while the site is still open.
2. **Match the email.** The import needs a Claude account that uses the same email address you used on anthropic.skilljar.com. If you have no such account, you can create a free one.
3. **Sign in to Claude Academy** with that Claude account.
4. **Start the import.** Use the "Import your Skilljar progress" banner on Your learning. The same option is available in Settings.
5. **Find your courses.** They are listed on Your learning after the import. The banner doesn't return once you have imported, so its absence at this point is expected.

**What you will see afterward**

Every certificate carries over, and so do nearly all of your courses. In Academy a certificate takes the form of a completion badge, and it keeps the date on which you originally earned it.

The import doesn't bring your position inside a course that you hadn't finished. If you had stopped partway through a course on the old site, Academy won't resume from that point.